Being asked for a texted code you never enabled, or seeing digits of an unfamiliar phone number when signing in to Claude, suggests another person may have access to your account. Report this to Support by clicking the message icon found at the bottom right of any Claude Help Center page. Even then, Support is unable to sign you in without a code. The setting involved is two-step verification by text message.